# Worked example: separating staging from production on Claude Platform on AWS

A team sends staging and production traffic through one workspace and can't tell the two apart in its costs. On Claude Platform on AWS, usage, quotas, cost, files, batches, and Skills all roll up by workspace, so the fix is a second workspace.

**Create it.** The team calls the Admin API's create-workspace endpoint through the `us-west-2` endpoint. Creating acts on the organization, so the call needs no `anthropic-workspace-id` header. The region of the endpoint called becomes the workspace's region, here `us-west-2`. Suppose the new ID is `wrkspc_01AbCdEf23GhIj`.

**Point staging at it.** Inference and resource requests carry the ID in a header:

```text
anthropic-workspace-id: wrkspc_01AbCdEf23GhIj
```

A workspace belongs to exactly one AWS region, so staging must keep calling the `us-west-2` endpoint to reach it.

**Scope access.** Workspaces are the primary IAM resource on this platform. The staging role's IAM policy grants access by naming the workspace ARN, which ends in the same ID as the header:

```text
arn:aws:aws-external-anthropic:us-west-2:123456789012:workspace/wrkspc_01AbCdEf23GhIj
```

A policy can deny access to the production workspace by naming its ARN in the same way.

**Inspect the resources.** In the Claude Console, **Files** handles uploaded files, **Skills** handles Agent Skills, and **Batches** handles batch processing jobs. Each of the three reads and writes through the AWS gateway, which puts them under the platform's IAM actions.

**Read the split.** The Console's **Cost** page breaks spending down by model and workspace, so staging now stands on its own. AWS Cost Explorer shows the aggregated Claude Consumption Unit (CCU) line item, and invoicing is managed by AWS Marketplace.